How long can an application keep calling the Claude model it was built on? For Claude Opus 5, which is still available as a legacy model, the commitment is retirement no sooner than July 24, 2027, and migrating to Claude Opus 5.6 is worth considering. To answer the same question for any other Claude model, look up its retirement commitment and lifecycle status at https://platform.claude.com/docs/en/about-claude/model-deprecations, the Claude Platform page named "Model deprecations", which covers them all.